Orla is a connector listed in the Claude marketplace that opens a user's Orla books to Claude. Its listing limits the access to reading and light bookkeeping, and nothing else. Through it, Claude can see accounts and balances, transactions, budgets, net worth, and who owes whom. The listing sums up the boundary in two short sentences: "It records and sorts. It cannot move money."